Covered Models, the Anthropic models such as Claude Fable 5 that require 30-day data retention, can be accessed under Anthropic's Business Associate Agreement (BAA) in three ways:

- Through the HIPAA-ready API.
- Through Chat on HIPAA-ready Claude Enterprise plans.
- Through Claude Code (local mode) and Cowork (local mode) on HIPAA-ready Claude Enterprise plans, provided the HIPAA configuration is applied to both products and Claude Code runs without zero data retention (ZDR).

Each route also requires that the organization has signed the BAA.